# Troubleshooting `GET /v1/compliance/activities` (Claude Compliance API)

**The request returns a 400 error after a header change.** Inspect `anthropic-version`. Any value that is not an available API version causes a 400, and an empty value counts as invalid. Leaving the header out entirely behaves differently: this endpoint then assumes `2023-06-01`. Some other Compliance API endpoints answer a missing header with a 400, so send an available version on every request.

**The query includes some types and excludes others.** `exclude_activity_types[]` drops activities of the types you list, while `activity_types[]` keeps only the listed types. The two cannot appear together in one request, so use one of them.

**The first page shows recent events, but you expected the oldest.** Results are sorted by `created_at`, and `order` defaults to `desc`, newest first. Send `order=asc` for oldest first, which suits incremental sync.

**An incremental sync is missing records.** Ingestion is asynchronous, so there is a short delay before an activity can be queried. When a job pages with `order=asc` and `after_id`, a late row stamped earlier than the cursor position is skipped. For at-least-once delivery, re-query an overlapping window from time to time using `created_at.gte`, and deduplicate on `id`.

**You need to filter on more organizations than one call allows.** `organization_ids[]` accepts up to 20 values, given as `org_...` IDs or organization UUIDs. List them with `GET /v1/compliance/organizations`.

**Sign-in copies for one organization do not appear.** Some sign-in, failed sign-in and sign-out activities are copied to each organization they apply to. A parent organization key never returns those copies, even with `organization_ids[]` set. A key restricted to one organization returns that organization's copies.